A junior developer at a design agency is storing references to files that Claude generated. He wonders whether he can split each identifier into pieces to recover a date or a chat number.

The identifier gives him nothing documented to extract. In the Claude Compliance API, the metadata object for such a file is `GeneratedFileRetrieveResponse`, and its `id` field is an opaque generated-file ID, typed as a string. Anthropic's documentation illustrates the form with one example, `claude_gen_file_abc123`. "Opaque" means the value is meant to be used whole, so he stores it unchanged and places it in request paths:

```
GET /v1/compliance/apps/chats/generated-files/claude_gen_file_abc123
```

The details he wanted have their own fields in the response: `created_at` holds the creation timestamp and `claude_chat_id` holds the chat, and either one can be null.